A small team sells an app that turns soil readings and forecasts into plain planting advice for allotment gardeners. It calls Claude, and the team wants to move it to a newer model. Their current check is to read a few answers before and after the switch and trade opinions, which settles nothing.

What they lack is an eval: a set of example inputs, a way to run the app on each one, and a way to grade what comes out. A model migration is one of the typical moments for building one, along with rewriting a prompt or adding a tool, because each of these changes raises the same question of whether the app got better. The command for building it is:

```
/claude-api build-eval
```

With the eval in place, the team can tell whether the new model helped.